**List Spend Limit Increase Requests: former members are excluded**

The Claude API's List Spend Limit Increase Requests endpoint (`GET /v1/organizations/spend_limit_increase_requests`) applies a membership condition to what it returns. A request is left out of the results when its requester, the person who asked for the increase, is no longer a member. The list is therefore not a complete history of every request ever made, because entries from departed requesters are absent.